**From a two-line text to a feature-length script**

Marcus is a paramedic who writes on his days off. This morning he needs a short, tactful message telling his landlord that the heater is broken again. This year he wants to finish a draft of a film about a night-shift ambulance crew. He had been keeping a folder of copied templates for the small messages and staring at a blank page for the big project.

Claude, Anthropic's AI assistant, suits both jobs because it writes across different formats and styles. It can help draft everything from a text message or an email to a screenplay or a novel. For the landlord, Marcus can ask, "Help me write a polite two-sentence text about my broken heater." For the film, he can ask, "Help me draft the opening scene of a screenplay set inside an ambulance at 3 a.m."